The search feature in a railway operator's contract archive worked well in a demo with short memos. Loaded with real track access agreements, each of them very long, it started surfacing the wrong files, and the planners need exactly the right agreement when they ask.

The developer followed the usual path. Searching a collection of documents with an LLM normally involves retrieval-augmented generation (RAG), in which relevant material is retrieved for the model to work from. A basic RAG approach might be insufficient in two scenarios, though: when documents are large, and when precise information retrieval is crucial. This archive has both.

Summary indexed documents is an advanced RAG approach for such cases. Claude first generates a concise summary for every agreement in the archive, and for a planner's query Claude then ranks how relevant each of those summaries is.